**Fixing a wrong bucket name or region during EFS setup**

A mistyped project number, bucket name or region can't be edited in place after you click **Continue** while connecting Google Cloud storage for Enterprise Frontier Safeguards, a beta feature. The only fix is to delete the storage destination (the Claude Console's term for Anthropic's record of the bucket) and connect it once more. Review all three beforehand: the name should be new and unlikely to be taken, and the region starts at `us-east5` unless you pick another. These fields appear in the Console's **Connect storage** dialog.